**Quickest way to run a TypeScript MCP reference server?**

Run it directly with `npx`. TypeScript-based Model Context Protocol (MCP) reference servers can be used that way, with an exact version pinned after the package name. This command starts the Memory server, the persistent memory system based on a knowledge graph:

```bash
npx -y @modelcontextprotocol/server-memory@2.2.2
```

Here `@modelcontextprotocol/server-memory` is the package and `@2.2.2` is the version pin. Always specify an exact version. Check the package's npm page for the current one, and update the pin when a security fix is released. Keep in mind that the pin doesn't cover the package's dependencies. Python-based reference servers use `uvx` or `pip` instead.